The summary from a compaction reaches TypeScript Agent SDK hooks as the string `compact_summary`, which belongs to `PostCompactHookInput` on the `PostCompact` event. Custom instructions show up on the other side, as `custom_instructions` in `PreCompactHookInput` for `PreCompact`, and that value can be `null`. To tell a manual compaction from an automatic one, either hook reads `trigger`, set to `"manual"` or `"auto"`.

```typescript
function logCompaction(input: HookInput) {
  if (input.hook_event_name === "PreCompact") {
    console.log(input.trigger, input.custom_instructions);
  } else if (input.hook_event_name === "PostCompact") {
    console.log(input.trigger, input.compact_summary);
  }
}
```